**`cloud_recording:read:content` and Zoom recording failures**

`cloud_recording:read:content` is the scope that the partner-built Zoom plugin's MCP error reference points to in two recording symptoms. When `get_recording_resource` fails on scope, the likely cause is that this scope is missing. When recording search or listing works but transcript-capable retrieval fails, the token likely has list scope without content scope. The fix is to add `cloud_recording:read:content` and mint a new token.